Ravi reviews security for his company's internal tools. A colleague's Model Context Protocol (MCP) server suggests project names as people type into a prompt, and Ravi notices that anyone could enter one letter after another and list every project, including ones they cannot open.

MCP treats this as a security matter for completion, its feature for suggesting argument values through `completion/complete`. Implementations MUST do four things: validate all completion inputs, implement appropriate rate limiting, control access to sensitive suggestions, and prevent completion-based information disclosure. The letter-by-letter listing Ravi found falls under the last two requirements, so the server has to restrict who can see those names in its suggestions. His review should also confirm that typed values are validated and that requests are rate limited, since those are mandatory too.